# Glossary: the identifiers in an Inference hooks prompt frame

In Claude Enterprise organizations that use Inference hooks, Anthropic sends a JSON *prompt frame* to the organization's AI security server, which answers with an allow or deny verdict. The frame has nine fields: `type`, `request_id`, `tenant_id`, `actor`, `source`, `messages`, `session_id`, `model`, and `metadata`. Several of them identify something, each at its own scope.

**`request_id`** (string). Names a single frame and exists for correlation. It is opaque, and its value equals the `webhook-id` header.

**`session_id`** (string or null). Names a conversation, when one exists. Treat it as opaque and do not parse it. For Claude Code it is weaker than it looks: a best-effort session identifier asserted by the client.

**`actor.id`** (can be null). Names the account. The `actor` object is the principal that the request is attributed to, discriminated on `type`, whose value is `"user"`. Its `id` is a tagged identifier, such as `user_01AbCd...`, that stays the same across requests for one account. The sibling fields `email_address` and `groups` can each be null as well.

**`tenant_id`** (string or null). Names the organization that the request belongs to, again as an opaque value.

**`model`** (string or null). Names the model by its public identifier, for example `claude-sonnet-4-5`, when that is available.

The content being judged lives apart from these identifiers, in `messages`: the conversation transcript up to the current model call. To match a log line to one frame, use `request_id`. To follow an account over time, use `actor.id`, with a fallback for the null case.